Someone who wants to handle virtual payment cards and look at spending patterns directly from Claude can find a plugin for that in the Claude marketplace. It covers two jobs, card management and the tracking of spending patterns. The plugin is named Privacy.com, and its marketplace address is claude.com/marketplace/plugins/privacy.